Sofia wrote a Claude Code mod, plugin code that calls Claude Code's `$` methods, which relies on the user's saved claude.ai sign-in. In long sessions it used to stop working once the sign-in refreshed, so she added logic that requested a new handle on a timer.

The handle comes from this call:

```
$.session.authorize()
```

Claude Code 2.1.333 (November 30, 2026) improved `$.session.authorize()` in mods so that a handle for a saved claude.ai sign-in keeps working after the sign-in refreshes. For users on that version or later, Sofia's mod can hold on to the handle across a refresh, and the timer is unnecessary for that case. She keeps the workaround only if the mod has to support people on earlier releases.